**Q: I'm new to the Claude Compliance API and I'm sketching a table to hold local sessions. What fields does one of these records have?**

A local session object has `type` set to `"compliance_local_session"` and nine other fields:

- `id`: the session identifier, prefixed `clls_`
- `created_at` and `updated_at`: timestamps of the first and last retained inference calls
- `organization_uuid`: the child organization the session belongs to
- `product_surface`: the product the session ran in, or null when not recorded
- `tags`: tag keys mapped to values, from the latest retained call
- `truncated`: true above 100,000 inference calls
- `user`: the authenticated user at the time of the session
- `workspace_id`: the workspace, or null

Both the list endpoint and `GET /v1/compliance/apps/sessions/local/{local_session_id}` return this object.